**`error.details.repositories` after an access-level error**

`error.details.repositories` lists the entries that caused a `repository_read_only` or `repository_writable` error, both status `400`, in the Claude Tag API (beta, Claude Enterprise organizations only). Dropping those entries from the list you sent keeps the access that the Bundle already grants. After `repository_read_only`, removing them from `repositories` leaves the repositories read-only. After `repository_writable`, removing them from `read_only_repositories` leaves write access in place. Sending both lists is the alternative, used when the level should change.